**Honestly, I get these stats terms mixed up. My Claude app tags product reviews that mention a defect. Which metric goes with which group of cases, and do I drop accuracy?**

Keep accuracy, but don't let it stand alone. In a classification eval of a Claude app, the positives are the cases that should get the tag (reviews mentioning a defect) and the negatives are those that shouldn't. Report five separate numbers:

- **Precision**, on the positives: how many tagged reviews truly mention a defect.
- **Recall**, on the positives: how many defect reviews got tagged.
- **Specificity**, on the negatives: how many clean reviews stayed untagged.
- **False-positive rate**: how often a clean review was tagged wrongly.
- **Overall accuracy**, listed next to the others.

Each one is reported as its own metric.